# How to run an MCP prompt as a command in Claude Code

A Model Context Protocol (MCP) server gives Claude Code access to an external system such as GitHub or Jira. Besides tools, a server can expose prompts, and Claude Code turns those prompts into commands that you type in your session.

**1. See what is available.** Type `/` at the Claude Code prompt. The list of commands includes those that come from MCP servers. Each MCP prompt appears in the form `/servername:promptname (MCP)`.

**2. Know the second spelling.** A prompt also runs when you type it as `/mcp__servername__promptname`, with two underscores after `mcp` and two between the server name and the prompt name. The examples below use this spelling.

**3. Run a prompt that needs no input.** Enter the command by itself. This runs the `list_prs` prompt of a server named `github`:

```text
/mcp__github__list_prs
```

**4. Add arguments when the prompt takes them.** Write them after the command and separate them with spaces. The first example passes one argument, and the second passes two:

```text
/mcp__github__pr_review 456
```

```text
/mcp__jira__create_issue login-bug high
```

**5. Adjust unusual server names.** In the `/mcp__servername__promptname` form, the server name keeps its ASCII letters, digits, underscores and hyphens. Type `_` in place of any other character. A server named `core-tools` is typed unchanged, while a server named `team.jira` becomes `team_jira`, as in `/mcp__team_jira__create_issue login-bug high`.